**I thought a Managed Agents session's history and its live stream never overlap. Why would my Java reconnect code need a set of ids?**

They can overlap. When you reconnect to a Claude Managed Agents session midway, the stream is open and buffering while you list past events, so one event may come from both `list` and `streamStreaming`. The client dedupes by event `id`, and it fills the set from history before it tails anything live:

```java
var seenEventIds = new HashSet<String>();
for (var past : client.beta().sessions().events().list(session.id()).autoPager()) {
    Optional<Map<String, JsonValue>> obj = past._json().orElseThrow().asObject();
    seenEventIds.add(obj.orElseThrow().get("id").asStringOrThrow());
}
```

This runs inside the try-with-resources block that opened `client.beta().sessions().events().streamStreaming(session.id())`. The live loop that follows skips every event whose id is already in `seenEventIds`.